Up to three U.S. jurisdictions per run is the reach of the Westlaw Deep Research reports available through Anthropic's Claude for Legal marketplace. The reports are fully cited and draw on secondary sources, Practical Law, regulations, statutes and caselaw. Access depends on a CoCounsel Legal subscription in which the MCP connector, the link between Claude and the service, has been enabled, with authorization through OAuth. Thomson Reuters built the plugin that delivers this, `cocounsel-legal`.